**Setting a Claude Code preference in one line**

Switching to the dark theme, turning on verbose output, or choosing `sonnet` as the model can each be done in Claude Code by typing a `key=value` pair after `/config`: `/config theme=dark`, `/config verbose=true`, or `/config model=sonnet`. To find out which keys are accepted, run `/config --help`. Without any pairs, `/config` or its alias `/settings` brings up the Settings interface, the place to turn on settings that need confirmation.